`onMeetingStatus` and `onRoomStatusChange` are status events in the Client View (full-page mode) of the Zoom Meeting SDK for Web. With `onMeetingStatus`, `data.status` is 1 for connecting, 2 for connected, 3 for disconnected or 4 for reconnecting. `onRoomStatusChange` concerns breakout rooms, and its status is 2 for InProgress, 3 for Closing or 4 for Closed.

```javascript
ZoomMtg.inMeetingServiceListener('onMeetingStatus', (data) => {
  console.log('Meeting status:', data.status);
});
```